**Decision guide: keep-tail compaction on AWS**

Keep-tail compaction summarizes the older part of a Claude conversation and resends the latest turns unchanged after the summary block. It is a beta feature of the Messages API (`compact-2026-09-04`), and three AWS routes offer it: Amazon Bedrock, Amazon Bedrock (bedrock-runtime), and Claude Platform on AWS. Their model lists differ, so choose by the model you need.

| Family | Amazon Bedrock | Bedrock (bedrock-runtime) | Claude Platform on AWS |
| --- | --- | --- | --- |
| Claude Fable | 5.1, 5 | 5.2, 5.1, 5 | 5.2, 5.1, 5 |
| Claude Mythos | 5.1, 5 | 5.2, 5.1 | none |
| Claude Opus | 5.5, 5, 4.8, 4.7 | 5.6, 5.5, 5, 4.8, 4.7, 4.6 | 5.6, 5.5, 5, 4.8, 4.7, 4.6 |
| Claude Sonnet | 5.5, 5 | 5.6, 5.5, 5, 4.6 | 5.6, 5.5, 5, 4.6 |
| Claude Haiku | 5.5 | 5.5 | 5.5 |

**If you need Claude Mythos 5.2,** bedrock-runtime is the one AWS route that lists it. **For Claude Mythos 5,** the one AWS route is Amazon Bedrock's Messages API. **Claude Mythos 5.1** appears on both Bedrock routes, while Claude Platform on AWS lists no Mythos model at all.

**If you need Fable 5.2, Opus 5.6, Sonnet 5.6, Opus 4.6 or Sonnet 4.6,** pick bedrock-runtime or Claude Platform on AWS, because Amazon Bedrock's Messages API does not list them for this feature.

**If you choose bedrock-runtime,** plan for a different way of enabling the beta. The feature is reached through the InvokeModel API, and the `compact-2026-09-04` beta travels in the request body.